**Q: After renaming an MCP server for Claude Sonnet 5.6, my stored history still shows the old name in past tool calls. Leave it or rewrite it?**

Rewrite it. In a running conversation, change `server_name` (Java, PHP: `serverName`; C#, Go: `ServerName`) in every `mcp_tool_use` block you send back. That edits earlier turns, which Claude Sonnet 5.6 rejects by default. So send the `thinking-binding-controls-2026-08-01` beta header and keep this setting until the conversation ends:

```json
{
  "model": "claude-sonnet-5-6",
  "max_tokens": 16000,
  "thinking": {
    "type": "adaptive",
    "block_binding": { "prefix_mismatch_behavior": "drop_block" }
  },
  "messages": [{ "role": "user", "content": "..." }]
}
```

The API then drops the failing thinking blocks and lists them in the response's top-level `input_transformations` array. Use `"drop_block"` only as a stopgap, because dropping blocks can raise output tokens.